Sixty thousand milliseconds, written `60_000`, is the pause between status checks in this TypeScript helper for Claude's Message Batches API. A promise resolved by `setTimeout` provides the delay, and the exit test comes before it, so a finished batch is returned without an extra wait. The status itself is read from `processing_status` on the batch that `client.messages.batches.retrieve()` returns, and `"ended"` is the value that stops the loop.

```typescript
import Anthropic from "@anthropic-ai/sdk";

const client = new Anthropic();

async function waitForBatch(id: string) {
  while (true) {
    const batch = await client.messages.batches.retrieve(id);
    if (batch.processing_status === "ended") return batch;
    await new Promise((resolve) => setTimeout(resolve, 60_000));
  }
}
```